No new Managed Agents session is required just because a file was left out at creation. After uploading the file with the Anthropic Java SDK, describe it by ID alone, wrap that description in `ResourceAddParams`, and send it to the open session. The beta method that performs the attachment is `client.beta().sessions().resources().add(...)`.

```java
var extraFile = BetaManagedAgentsFileResourceParams.builder()
    .fileId(file.id())
    .build();
client.beta().sessions().resources().add(session.id(), ResourceAddParams.builder()
    .betaManagedAgentsFileResourceParams(extraFile)
    .build());
```